Before a team reorganization, Fatima wants to sort a role's organization-wide grants into "things members can use" and "things members can administer". The exported values look mixed: one says `chat`, several share a prefix, and one seems to cover many things at once.

Her export came from the Claude API's List RBAC Role Permissions endpoint, a beta endpoint in the RBAC Roles API for Claude Enterprise organizations only. When a permission's `resource` has type `organization`, its `action` falls into one of three groups:

- a product-feature entitlement, for example `chat`;
- an admin-panel permission entitlement, following the pattern `permission_*`;
- a blanket capability-access mode, either `capability_access_all` or `capability_access_all_ga`, which grants many product-feature entitlements through one row.

Fatima puts the `permission_*` values in her administration column, handles the two blanket modes as a separate group, and lists product-feature entitlements under what members can use.